**Q: Once a workspace is on EFS, who actually reviews what the monitoring turns up?**

Your own team does. In a workspace configured for Enterprise Frontier Safeguards (EFS), the offering that lets you bring your own storage and do your own review, your team receives a Safety Case to review in place of Anthropic's team.

Anthropic Human Review, the process in which Anthropic's approved reviewers examine what automated safety monitoring finds, is always off in an EFS workspace. You can't have both at once in the same workspace. Automated safety monitoring itself keeps checking prompts and responses for misuse under EFS. Before Anthropic Human Review goes off, learn how reviewing Safety Cases works, since that job moves to your team.